Whether a model would admit uncertainty instead of fabricating an answer was one of four grading criteria in a comparison of leading frontier models; the team called it "safe failure." The other three were factual reliability, latency and cost per task, and instruction-following across long agentic chains. Candidates faced inputs of up to 200,000 tokens, multi-step agents calling internal APIs, and synthesis tasks where tone, factual accuracy, and auditability all had to hold together. The evaluator was JAKALA, the Milan data and AI company, which went on to select Claude.